Bugs in Claude API code can be caught earlier, while the code is still being edited, thanks to the typing in the Anthropic Python SDK. On the response side the types are Pydantic models, and on the request side nested parameters are `TypedDict`s. Editors draw auto-complete and documentation from both. Seeing type errors in VS Code takes one configuration step: give `python.analysis.typeCheckingMode` the value `basic`.